**`claude agents` replies in Claude Code 2.1.287**

Replies sent from `claude agents` changed in Claude Code 2.1.287 to arrive as queued messages. The same change affected slash commands: one sent while a turn is running now runs when that turn ends. The exception named in Anthropic's changelog for that release is `/stop`, which is left out of the wait-until-the-turn-ends rule.